**Q: Total beginner here, handling operations at a nonprofit. What's a sensible first thing to ask Claude?**

Ask Claude to learn where your organization keeps everything. That is the opening move in the Claude Academy tutorial "Claude for nonprofits in action: getting started," which follows someone in your position: an operations lead who is new to Claude. Her first request is for Claude to learn where things live across her organization, and the drafting work comes later. From that request, Claude asks her some questions, she connects a tool it cannot reach yet, and Claude stores the resulting map in memory for use on later tasks such as a grant report.